The number of agents a job needs helps select the Claude Code feature for it. A few delegated tasks per turn is the scale of subagents and of skills. A handful of long-running peer sessions is the scale of an agent team. Dozens to hundreds of agents in one run is the scale of a dynamic workflow, a JavaScript script executed in the background. That last option requires a paid plan, Anthropic API access, Amazon Bedrock, Google Cloud's Agent Platform or Microsoft Foundry, and on Pro it is enabled in `/config`.